An engineer on a parcel locker service is ready to swap the GitHub token of some code that an agent is working on. He saved the session's ID and knows the repository's address, but the update call asks for a third identifier that he never recorded.

That identifier is the resource ID. In Claude Managed Agents a mounted GitHub repository is a resource of its session, and listing the session's resources reveals the ID. In the Ruby SDK:

```ruby
listed = client.beta.sessions.resources.list(session.id)
repo_resource_id = listed.data.first.id
```

Taking `first` suits a session whose first resource is the repository. If files or other resources are mounted too, he can print the entries, skipping memory stores because those have no `id`:

```ruby
listed.data.each { |entry| puts "#{entry.id} #{entry.type}" unless entry.type == :memory_store }
```

The ID then becomes the first argument of `client.beta.sessions.resources.update`.